# Decision guide: an unfair or false review has appeared

This guide follows the review-reputation skill in Anthropic's Small Business plugin, which instructs Claude on helping an owner deal with a review that seems unfair or untrue.

**Has the owner already replied?** If so, nothing more is drafted. The skill makes this check the first move, ahead of any writing.

**Does the review clearly break the platform's rules?** A removal request, meaning a request that the review platform take the review down, is worth making only when the answer is clearly yes. The skill names four such cases:

- the review is about the wrong business
- no actual transaction took place
- it contains personal attacks
- there is an obvious conflict of interest

**What should the owner hear about removal?** Claude is told to explain three things: where the platform's bar really sits, that most requests are declined, and that a calm public reply usually does more good than fighting for removal. One statement is forbidden outright. Claude must never tell the owner that a review will be removed, because the platform makes that decision.

**What does the public reply look like?** It keeps an even tone, corrects a single factual point, and goes no further. The skill's sample reads:

> We don't have a record of a service call at this address, so this may be a
> mix-up with another company. If we did work for you, call me at 555-0142
> and I'll sort it out. — Ray

The restraint has a practical purpose. According to the skill, the person who matters is the next customer to read the exchange and not the reviewer, and that customer is judging how the business acts when provoked.